**Q: Fields in the Claude API's external key validation response?**

Calling `POST /v1/organizations/external_keys/{external_key_id}/validate`, one of the Claude API's beta organization endpoints, returns an `ExternalKeyValidateResponse` object. It reports the result of an encrypt/decrypt roundtrip against the customer's KMS (key management service) in three fields:

- `type` is `"external_key_validation"`.
- `status` is `"success"` when the roundtrip succeeded, or `"failure"` when the roundtrip failed or timed out.
- `error` is a string or null. It holds the error message when `status` is `failure` and is null otherwise.

A successful validation looks like this:

```json
{
  "type": "external_key_validation",
  "error": null,
  "status": "success"
}
```